The **Sign in with AWS** page is the first-launch screen for in-app AWS sign-in in Claude Desktop on 3P with Amazon Bedrock. Its button begins an OAuth device-authorization flow against the OIDC endpoint of the organization's IAM Identity Center, and it opens the AWS access portal in the system browser. While the browser prompt is up, the app shows a short verification code. The user relies on that code to confirm that the prompt in the browser belongs to the app that asked for it.